Access to Claude Models on Google Cloud (Anthropic managed) depends on pieces that live in Google Cloud: a Marketplace subscription, two services enabled on the project (`claude.googleapis.com` and `anthropic-managed-claude.cloudpartnerservices.goog`), and IAM roles such as `roles/claude.user`. When you need help because of trouble with access, or with the Google Cloud account itself, go to https://cloud.google.com/support. That address leads to Google Cloud Support, which handles account and access problems for this offering.